Every Monday, someone on a hospital network's security staff scrolls through old announcements to work out whether the Claude models behind their alert sorter are still in service. One of those models is Claude Mythos 5, and the others came from different releases, so the hunt takes a while.

Claude Platform tracks this in one place. The "Model deprecations" page, at https://platform.claude.com/docs/en/about-claude/model-deprecations, gives the lifecycle status of every Claude model, so a single visit covers the whole set the team uses. For Claude Mythos 5 (model ID `claude-mythos-5` on the Claude API), the status on its overview page reads "Active (verification required)": the model is offered only to organizations verified through Anthropic's verification programs. The Monday routine can shrink to opening the deprecations page and comparing each listed status against the team's own list of models.